A real estate listings company has a certificate template that was written for client logins. A developer copies it to issue the server certificate for Claude's connection to the listings database tools. The result lists client use as its only purpose and has no identifier pointing to the issuer's key.

Both details need correcting for an MCP tunnel in Claude Enterprise. A server certificate that the organization issues must have an `AuthorityKeyIdentifier`, and its value must match the `SubjectKeyIdentifier` of the certificate authority (CA). The `ExtendedKeyUsage` rule is conditional: if the extension is present, it must include `serverAuth`.

The developer should add `AuthorityKeyIdentifier` to the template and compare it with the CA's `SubjectKeyIdentifier` after issuing. For `ExtendedKeyUsage`, there are two valid choices, which are adding `serverAuth` to the extension or issuing the certificate without that extension.